**The Miller demo: a fictional client in Claude for Financial Advisors**

Claude for Financial Advisors is an Anthropic plugin of ready-to-run workflows for Claude Cowork, kept in the GitHub repository anthropics/claude-for-financial-advisors. One of its skills, `/pre-meeting`, builds a prep document for a client review. The file `skills/onboarding/references/miller-demo.md` holds a sample of that output, titled "Quarterly Review Prep — Jordan & Casey Miller". It shows what `/pre-meeting` produces for a real household once an advisor's systems are connected.

The Millers do not exist. A notice at the top of the document labels them a "Fictional sample client" and says that every name, figure and date is illustrative and drawn from no system. The notice also states: "Nothing here was pulled from, or should ever be written to, any connected tool."

Two unnumbered blocks open the document, an Executive Summary and a Data Note. Numbered parts follow, and the first five are Client Snapshot, Relationship Signals, Since We Last Met, Portfolio Review and Planning Opportunities.

The Data Note records what the rest of the document rests on. It names each system with its as-of date: CRM, portfolio platform, meeting notes, email, planning platform and portfolio analytics platform. It then identifies the analytics subject, which was built from the day's holdings and saved as *Miller — Pre-Meeting 2026-09-25*. It gives the amount the figures were computed on ($2.4M, with nothing excluded) and the reference model with its date (the assigned 60/35/5 model, as of 2026-06-30).